# Note to a new on-call engineer: Docker Compose hosts after a connect token leak

Welcome to the rotation. Several of our hosts run a Claude Enterprise MCP tunnel with Docker Compose, and each one connects to Anthropic with a connect token. Anyone who copies that token could take requests meant for our MCP servers. An Owner therefore revokes a leaked token immediately, and every host that used it disconnects until it gets a new one.

You don't create the replacements. For each cluster or host that used the leaked token, the Owner makes a token under **Connect tokens** on the tunnel's page in claude.ai and passes it to you through our secrets manager. Deploying it is your job.

On each host, work from the install's deployment directory and do three things:

1. Put the new token in `data/connect-token`.
2. Force-recreate the `tunnel-client` service.
3. Read that service's log.

The second and third steps are these commands:

```bash
docker compose up -d --force-recreate --no-deps tunnel-client
docker compose logs tunnel-client
```

The log has to satisfy two conditions. It must contain `relay authenticated`, and it must have no `at capacity` line. A log that shows both lines has failed the check. When either condition isn't met, look up the cause in the tunnel client errors documentation.

Sometimes the Owner's check of the tunnel's certificates also finds that our certificate authority (CA) was revoked. Calls fail until that CA is replaced, but the tokens still come first: deploy the new connect tokens, then replace the revoked CA straight afterward.